**Q: I'm moving some Claude calls in our C# service to beta endpoints for context editing and an MCP server. Where does the SDK keep those types?**

Look in `Anthropic.Models.Beta.Messages`. In Anthropic's official C# SDK for the Claude API, that namespace holds the beta-endpoint equivalents of the regular message types: its own `MessageCreateParams`, `BetaMessage`, the `BetaTool*` classes (names starting with `BetaTool`), and `Speed`. It also contains `BetaRequestMcpServerUrlDefinition` and the configs for context editing and compaction.

```csharp
using Anthropic.Models.Beta.Messages;
```

Use these types with calls on `client.Beta.Messages.*`, where `client` is your `AnthropicClient`. The non-beta path, `client.Messages.*`, takes its types from `Anthropic.Models.Messages` instead.